**Q: The connection dropped in the middle of a streamed MCP response. I figured I'd reconnect with `Last-Event-ID` and pick up where I left off. Is that right?**

Not under Model Context Protocol (MCP) specification revision 2026-07-28. That revision removed SSE stream resumability and message redelivery from the Streamable HTTP transport (SEP-2575), which took away both the `Last-Event-ID` header and SSE event IDs. When a response stream breaks, the in-flight request is lost, and missed messages are not redelivered. To try again, your client sends a new request and gives it a new request ID rather than reusing the old one.